Mounting only trusted repositories is the rule for Claude Managed Agents sessions, because skill files inside a repository act as instructions to the agent. A single scan at session start reads the checked-out branch or commit and picks up skills located at exactly `.claude/skills/<name>/SKILL.md` under the repo root. Nothing has to be uploaded or added to the agent's `skills[]` array. Two conditions apply: the sandbox must be a cloud one, and the `read` tool is required. This automatic discovery happens when the repository is attached as a `github_repository` resource.